**Q: What if I'm running the StockPilot workshop and can't use callable agents? Does forecasting just stop working?**

There is a fallback. StockPilot's `forecasting` skill, from the anthropics/cwc-workshops repository, normally delegates harder forecasts to a `forecaster` callable agent, and it describes `callable_agents` as a research-preview feature. If that feature isn't available, the skill tells the agent to compute the rolling mean inline itself and set `confidence ≤ 0.55`. That value sits below the 0.6 threshold at which StockPilot's separate reorder-policy skill escalates. The result is that the reorder goes to human review, and nothing is auto-ordered on a number the agent couldn't validate.